**Local results for a weekend activity planner**

Users of a California weekend planner want nearby events, and the developer has been appending "in the US" to every query. Claude Managed Agents (beta header `managed-agents-2026-04-01`) has a setting for this: `user_location`, which localizes search results. It goes on the `web_search` entry in the agent toolset's `configs` and does not apply to `web_fetch`. The value is an object whose fields match the `user_location` parameter of the Messages API, so a developer who has used it there already knows the shape.

A Python config entry looks like this:

```python
{
    "name": "web_search",
    "user_location": {
        "type": "approximate",
        "country": "US",
        "timezone": "America/Los_Angeles",
    },
}
```

Java and PHP name the field `userLocation`, while C# and Go use `UserLocation`.